The `traces` block of the `anthropic_beta_telemetry_destination` data source, part of the Anthropic Terraform provider, holds a telemetry destination's settings for the traces it receives. A destination is an OpenTelemetry OTLP/HTTP endpoint that belongs to an organization. The block is read-only and has four attributes: `content_mode` (String), `enabled` (Boolean), `endpoint_url` (String) and `max_content_bytes` (Number). They report, in that order, what exported spans contain, whether the destination receives traces, the full URL traces are posted to, and the byte limit on content per span.